**The `https://zoom.us/oauth/token` refresh request**

`https://zoom.us/oauth/token` is the endpoint that the Zoom plugin's MCP (Model Context Protocol) setup guide uses to refresh a Zoom OAuth token. The request is a POST. The app's client ID and client secret go in as basic auth through curl's `-u` flag, and the body sets `grant_type=refresh_token` and passes the current refresh token.

```bash
curl -X POST https://zoom.us/oauth/token \
  -u "CLIENT_ID:CLIENT_SECRET" \
  -d "grant_type=refresh_token&refresh_token=YOUR_REFRESH_TOKEN"
```